# How to diagnose a missing reply from a Claude Code self-hosted environment

Two different problems look like silence when sessions run in a Claude Code self-hosted environment (public beta on Team and Enterprise plans). Decide which one you have, then follow its steps on the runner, the process in your network that executes sessions.

## Claude never answers the session's first message

The session was picked up, yet no response comes. If the runner's traffic to `api.anthropic.com` goes through a proxy, configure that proxy to relay the `/worker/events/stream` response as it arrives. Increasing the runner's timeouts has no effect on this problem.

## Claude Tag sometimes doesn't post its reply in Slack

The reply reminder is a hook that the control plane supplies, so confirm that the hook is able to run.

1. Check the runner version. It must be Claude Code v2.1.229 or later, because earlier runners ignore supplied hooks.

   ```bash
   claude --version
   ```

2. Check for Python inside the runner image. The hooks run `python3`, so this command has to succeed there.

   ```bash
   python3 --version
   ```

3. Look for `disableAllHooks` in each of these files:
   - `managed-settings.json`
   - the runner user's `~/.claude/settings.json`
   - the repository's `.claude/settings.json`
   - the repository's `.claude/settings.local.json`

4. Inspect managed settings for two more keys that can stop the hook: `allowManagedHooksOnly`, and a `strictPluginOnlyCustomization` that covers hooks.

Step 3 includes files inside the repository, so a correctly built runner image can still lose the reminder for a project whose own settings turn hooks off.